# Troubleshooting briefing: four Zoom MCP errors

The `zoom-mcp` skill belongs to the partner-built Zoom plugin for Claude, published in Anthropic's knowledge-work-plugins repository. Its error reference lists four codes that can appear while working with the bundled Zoom MCP server. Two concern the access token, one concerns the tool name and one concerns the resource being requested.

**`401 Unauthorized`.** The endpoint received no bearer token, or it rejected the one it was sent. Set the environment variable `ZOOM_MCP_ACCESS_TOKEN`, and afterwards restart Claude or re-enable the plugin.

```bash
export ZOOM_MCP_ACCESS_TOKEN="your_zoom_user_oauth_access_token"
```

**`-32001 Invalid access token`.** Three causes are given for this code: the token has expired, it is malformed, or it lacks required scopes. Refresh the OAuth token and verify the MCP-specific scopes. The skill notes that Zoom MCP's scope set differs from the older broad REST scopes.

**`-32602 Can not found tool`.** The active MCP server does not expose a tool under the name that was requested. Run `tools/list`, the protocol call for discovering tools, once more and use the names that the endpoint in question currently offers.

**`404`.** The skill is tentative here and calls this a possible downstream resource-not-found response. Its remedy is re-discovery: locate the target again with `search_meetings`, the meeting search tool, or with `recordings_list`, the tool that lists a user's cloud recordings.